An engineer at a warehouse company connected Claude Code to an inventory system through an MCP (Model Context Protocol) server. One tool needs a long explanation of its query rules, and she has been trimming sentences by hand to stay under a length limit.

Claude Code caps MCP tool descriptions and server instructions at 2,048 characters. Version 2.1.280, released September 22, 2026, added the environment variable `CLAUDE_CODE_MAX_MCP_DESCRIPTION_LENGTH` to change that cap. She can set the variable for her Claude Code session and keep the full explanation.

The scope deserves attention before she changes it. The variable applies to every MCP server in the session, so the new cap covers the tool descriptions and server instructions of her other connected servers as well as the inventory server.